General Translation's Claude connector reaches into Google Drive through a Google Drive integration. Using it, Claude can translate Google Docs, Slides and Sheets. Two of the connector's listed tools refer to this integration by name: `get_google_drive_context` and `get_google_drive_translation_status`. General Translation itself is an AI localization platform for software teams, and the connector is listed on the Claude marketplace.